**In my experience, a top-level key plus an org filter reproduces what that org's own key sees. Does that hold for the Compliance API Activity Feed?**

It does not hold for copied activities. The feed records sign-ins, sign-outs, and some setting changes once for the parent organization and copies them to linked organizations. A parent organization key never returns those copies, and `organization_ids[]` does not unlock them. With that key, read the originals by sending the request without the filter:

```bash
curl --fail-with-body -sS \
  "https://api.anthropic.com/v1/compliance/activities?limit=100" \
  -H "x-api-key: $ANTHROPIC_COMPLIANCE_ACCESS_KEY" \
  -H "anthropic-version: 2026-10-21"
```

To see an organization's copies, make the request with a key restricted to that organization.